**Q: Claude Code's `/model` picker used to show the models from our company gateway. After an update in May they vanished. What happened?**

Gateway model discovery became opt-in. Claude Code 2.1.126 (May 1, 2026) made the `/model` picker list models from the gateway's `/v1/models` endpoint when `ANTHROPIC_BASE_URL` points at an Anthropic-compatible gateway. That lookup was automatic only in versions 2.1.126 to 2.1.128. Version 2.1.129 (May 6, 2026) put it behind an environment variable, `CLAUDE_CODE_ENABLE_GATEWAY_MODEL_DISCOVERY=1`.

To turn discovery back on, set that variable alongside your gateway address (the URL below is a placeholder):

```bash
export ANTHROPIC_BASE_URL=https://gateway.example.com
export CLAUDE_CODE_ENABLE_GATEWAY_MODEL_DISCOVERY=1
claude
```